**`scope_id` on attach and detach events**

`scope_id` is where `ccr_agent_proxy_profile_bound` and `ccr_agent_proxy_profile_unbound`, the Activity Feed events for attaching and detaching a Claude Tag Bundle, hold the agent ID. That ID is prefixed `cagt_` and identifies a Slack channel or workspace. `ccr_agent_created`, `ccr_agent_updated` and `ccr_agent_deleted` put it in `agent_id` instead. The Claude Tag API is in beta for Claude Enterprise organizations only.